Teams that run Infor CloudSuites and want Claude connected to those applications can find a plugin for that purpose on the Claude marketplace. Of the CloudSuites applications, the connection begins with Infor M3. The plugin is named Infor, and its page is at claude.com/marketplace/plugins/infor.